**Check for Updates… for a blank Claude Desktop screen**

**Check for Updates…** is the second thing to try, after restarting the app, when Claude Desktop opens to a blank or unresponsive screen. On macOS, it is at **Claude > Check for Updates…** in the menu bar. On Windows, press the **Alt** key and select **Help > Check for Updates…**; an app installed from the Microsoft Store is updated through the Store instead. Linux updates go through apt. Restart Claude Desktop once the update is ready.